**`BetaRefusalFallbackMiddleware` (Anthropic SDK for Rust)**

`anthropic::beta::BetaRefusalFallbackMiddleware` is a helper that version 0.4.0 of the Anthropic SDK for Rust added on 2026-12-21. It handles `client.beta().messages()` calls whether or not they are streamed. When a model refuses, the middleware sends the request to the next model in your list, and the message receives one `fallback` block per change of model, matching the API's own `fallbacks` param. To keep a conversation on the model that accepted, pass a `BetaFallbackState` with `Call::extension`.